Whichever reply comes first is the one that counts when you answer a Safety Case (flagged activity sent to your team for review) in the Enterprise Frontier Safeguards beta. That reply closes the case, leaving no way to edit it or add a finding later. For this reason, a team uses a single route per case: either it writes a response file to the bucket where its Safety Cases are stored, or it sends one request through the Safety Cases API (beta, select platforms).